Priya builds a contract-drafting assistant on Claude Platform and plans to spend Friday wiring in the company's own encryption key from Google Cloud. She wants to know what has to be settled with Anthropic before she touches any key.

The feature she is after is customer-managed encryption keys (CMEK) with Google Cloud KMS, and three organization-level conditions come first on the Claude side:

1. CMEK is turned on for her organization.
2. The Compliance API is on.
3. Anthropic has approved the organization for Access Transparency.

The third condition depends on a decision by Anthropic, so Priya cannot meet it only by changing a setting herself. All three apply on Claude Platform, on Claude Enterprise, and on Claude Models on Google Cloud (Anthropic managed). Once they are in place along with the other prerequisites, she can create the Cloud KMS key.